Three destinations have to be reachable from a user's browser: the agency's identity provider, the Claude for Government host, and its sign-in service. An administrator who has handled Claude Desktop sign-in will recognize the list, since it is the same there. The requirement also applies to the standalone Claude Code command-line tool on Claude for Government, because the last part of its sign-in takes place in the browser.